The tres-asset-balance-validation skill in the TRES Finance plugin for Claude Code pairs regular TRES assets with DeBank tokens in three tiers, trying the most specific first:

1. Contract plus chain
2. Symbol plus chain
3. Symbol only

The skill calls the first tier the best and most precise match. It compares the TRES field `asset.contract.identifier`, lowercased, with the DeBank token's `id`, also lowercased, on the same chain.